**Can I recover from a bad tool call without restarting the conversation?**

*Claude called my weather tool with no `location`. I thought the only option was to throw the turn away, edit the tool definition and resend.*

Improving the tool's `description` and retrying is the best approach during development, but it isn't your only choice. The Claude API also lets you carry on: answer the invalid `tool_use` block with a `tool_result` that names the problem and sets `is_error` to `true`.

```json
{
  "role": "user",
  "content": [
    {
      "type": "tool_result",
      "tool_use_id": "toolu_01A09q90qw90lq917835lq9",
      "content": "Error: Missing required 'location' parameter",
      "is_error": true
    }
  ]
}
```

Claude can then issue another call with the missing value supplied. Because that retry is a new `tool_use` block, cap how many retries your loop permits.